To have a file on disk reach the Claude API as `application/json`, a Node program has to declare that type. Passing the read stream bare works with the Anthropic TypeScript SDK, but since it carries no type, the upload goes out as `application/octet-stream`. The fix is to hand the stream, `undefined` as the second argument, and a `type` option to `toFile`, then await the result.

```typescript
const file = await toFile(fs.createReadStream("/path/to/file"), undefined, {
  type: "application/json"
});
await client.files.upload({ file });
```